**Adding Zoom API calls to a Rivet Team Chat app**

Once the minimal Rivet app is set up, a usual next step is calling the Zoom API. The Zoom plugin from Anthropic's knowledge-work-plugins repository does this with typed wrappers on the `TeamChatClient` instance's `endpoints`, and it requires that the app include the scopes those calls need. Its sample fetches the user's channels by passing `{ path: { userId: "me" } }` to `chatChannels.listUsersChannels`.

```javascript
const channels = await teamchatClient.endpoints.chatChannels.listUsersChannels({
  path: { userId: "me" },
});
```